**Where do my banned-content categories go when Claude checks several messages at once?**

They go in the same user prompt as the messages, inside `<categories>` tags, one category per line. For batch content moderation with the Claude API, the prompt opens with an instruction that points to those categories, then lists the messages, then the categories. In Python, with `messages_str` holding the tagged messages:

```python
unsafe_categories = ["Hate", "Privacy", "Violent Crimes"]
unsafe_category_str = "\n".join(unsafe_categories)

assessment_prompt = f"""Determine the messages to moderate, based on the unsafe categories outlined below.

Messages:
<messages>
{messages_str}
</messages>

Unsafe Categories:
<categories>
{unsafe_category_str}
</categories>"""
```

The category list appears once and covers every message in the batch. After the closing `</categories>` tag, continue the prompt with the JSON response format you want back and any closing notes.